**I'm setting up Claude Desktop for our team with Claude Models on Google Cloud (Anthropic managed), and I get HTTP 400 with `Invalid workspace ID`. Which value is wrong?**

Three values are worth verifying for an HTTP 400 in Claude Desktop on 3P with this provider. The first is the Claude workspace ID, which must match the one shown in the Claude Console. To see it, open the Claude Console from Google Cloud and go to **Settings > Workspaces**. Opening the console takes a role such as `roles/claude.admin`, so ask a colleague with that role if you lack it. Then confirm the Google Cloud project ID and the model ID. `Invalid workspace ID` is only one example of an HTTP 400, and the same checks apply to the others.